**True or false: five claims about the Claude Platform in late December 2026**

**1. Claude Sonnet 5.6 launched at $4 USD per MTok (million tokens) of input.** False. On December 21, 2026, `claude-sonnet-5-6` launched at $2 USD per MTok of input and $10 USD per MTok of output, aimed at well-scoped coding, agent, and enterprise workloads.

**2. Changing the model ID is all that a move from Claude Opus 5.5 to Claude Opus 5.6 takes.** False. The December 21, 2026 release notes warned that existing code can break, for instance when it edits earlier messages, tools, or the system prompt of a conversation. They directed developers to the Claude Opus 5.6 migration checklist before switching.

**3. Fast mode for Claude Opus 5.6 reached both Google Cloud offerings on one day.** True. It launched on December 21, 2026, on Claude Models on Google Cloud (Anthropic managed) and (Google managed). Setting `speed: "fast"` gives faster output at premium pricing. For Google managed, it is set on a Messages API request and priced by Google Cloud.

**4. Every client had to be reconfigured for the new TLS certificates.** False. Anthropic said on December 18, 2026, that certificates for the Claude API, Claude Console, and claude.ai were changing to P-384 keys, and most clients need no changes. A client or proxy on TLS 1.2 without P-384 must enable TLS 1.3 (recommended) or P-384. Certificate pins need checking, and the Claude API will require TLS 1.3 in the future.

**5. Past Claude Science plugin usage moved to the `science` product.** False. From December 18, 2026, some such use in Claude Enterprise organizations counted under `science` instead of `chat`, `cowork`, or `chat_cowork_unified`, in the Usage and Cost Analytics API and the Claude Enterprise Analytics API's usage and cost reports. Earlier usage didn't move. Filters naming any of those three should add `science`, which also covers the Claude Science app.